A property-management startup runs a Go backend plus a few small Python and TypeScript services. It wants an agent that files maintenance requests on contractors' websites and in a desktop program, and must decide which service will host it.

The deciding fact on Claude Platform is where the toolset classes are available. The browser toolset class, which runs the browser use tool for webpages, is offered in the Anthropic Python SDK and TypeScript SDK. The computer toolset class, which runs the computer use tool for desktops, is offered in the same two SDKs. That points to one of the Python or TypeScript services as the home for the agent.

Both classes are in beta. Each of the two SDK repositories has guides for the browser toolset and the computer toolset.